The suffix `(current)` tells Claude which tab is active in a listing that the Claude API writes for the browser use tool (`browser_toolset_20260801`). That listing opens with `Available tabs:` and gives each tab its own line, indented by two spaces, for example `• tab_id tab-1: "Documentation" (https://example.com/docs) (current)`. Inactive tabs get no suffix. When your application's `browser_state` block has an empty `tabs` array, the text is `No tabs available`. The member tool whose result renders this way is `list_tabs`.